**Turning Claude's response blocks back into message history (Ruby)**

After running tools, a Ruby MCP (Model Context Protocol) client must add Claude's previous turn to the conversation before sending results. The MCP client tutorial rebuilds each `Anthropic::Models` block as a hash:

| Block | Hash |
|---|---|
| `TextBlock` | `{ type: "text", text: }` |
| `ToolUseBlock` | `{ type: "tool_use", id:, name:, input: }` |
| `ThinkingBlock` | `{ type: "thinking", thinking:, signature: }` |
| `RedactedThinkingBlock` | `{ type: "redacted_thinking", data: }` |

Thinking keeps its signature, since the API rejects the follow-up otherwise. The private method doing this conversion is `assistant_content(response)`:

```ruby
messages << { role: "assistant", content: assistant_content(response) }
```